`terraform plan` and `terraform plan -refresh-only` work as a pair for finding drift, meaning changes made outside Terraform, in resources managed by the Anthropic Terraform provider (`anthropics/anthropic`). Run both on the same schedule:

```bash
terraform plan
terraform plan -refresh-only
```

The second command shows a federation rule that someone enabled in another workspace. It has one limit: the change appears only if no `terraform apply` has run since it was made.